`claude ultrareview --post` in Claude Code (v2.1.227 or later; ultrareview is a research preview cloud code review) begins posting to the `github.com` pull request immediately after it prints the findings, and it writes the link to stderr. Nothing is posted if the run fails, is stopped, or times out. When the review completes but the comment doesn't get posted, Claude Code prints the reason to stderr and the findings remain on stdout, ready to be posted by hand.